**Questions and answers: Claude Code for debugging**

The answers below draw on "Fix software bugs faster with Claude," an article that Anthropic published on October 28, 2025.

*What kind of debugging is Claude Code meant for?*

Anthropic describes Claude Code, its command line tool for agentic coding, as built for autonomous debugging across large codebases. It handles investigations that span multiple files, and it implements fixes.

*What does a developer need in order to use it?*

Two things are required. The tool has to be installed with npm, and the developer needs either the Claude API or a Claude subscription.

*How is it installed?*

A single command does it:

```
npm install -g @anthropic-ai/claude-code
```

*What results has a customer seen?*

Anthropic reports figures from Ramp. Incident triage time there fell by 80%, weekly active usage across engineering teams was 50%, and AI-suggested code came to more than 1 million lines in 30 days.

*How did engineers describe adopting it?*

In the part of the article about Ramp, Senior Software Engineer Austin Ray said: "When we discovered Claude Code, our teams immediately recognized its potential and integrated it into our workflows."

*Which of Ramp's numbers bears most directly on debugging?*

The 80% reduction in incident triage time is the one tied to handling incidents, and Anthropic titled the example "Real results: Ramp's faster incident resolution." The other two figures, lines of AI-suggested code and weekly active usage, describe output and adoption.